A team lead at a subtitle studio is filling in a spreadsheet of every secret her team holds, with a column for what each one can do. The entries on the Claude Console's **API keys** page are all labeled just "API key," and she isn't sure how to classify them.

Those entries are Developer API keys. The Console uses the shorter label for the kind of key that works with the APIs that call Claude, such as Messages, Files, and Managed Agents. The other kind, the Admin API key, is for managing and reporting on an organization and can't call Claude.

Her spreadsheet can use a second column for type, because Developer API keys come in several types. These include personal keys and service account keys. A service account is a named identity in the organization that isn't a person.